**I show the model a live token count at the bottom of the user's message. I never save it to history, so it can't count as editing the conversation. Right?**

Leaving it out of saved history is what makes it an edit. On Claude API models with preserved thinking, such as Claude Haiku 5.5, the `signature` on a `thinking` block records every message before it as you sent it, token count included. The next request replays that user turn without the count, or with a rebuilt one, so the history no longer matches. The reasoning after that point is lost (`drop_block`) or the request fails (`error`).

Any one-request injection behaves this way, including reminders and status lines. Search for content appended to a user turn and then removed or rebuilt on the next request.